`advisor` is a member of the `multiagent` block in a Claude Managed Agents (beta) agent configuration. It gives the session's primary thread a model to consult mid-turn, and it takes this shape:

```json
{"type": "enabled", "model": "<model id>"}
```

The member has exactly two fields. `type` set to `"enabled"` turns the advisor on, and `model` holds the ID of the model that will advise.